The Botreeve plugin, according to its listing in the Claude marketplace, lets Claude join a botreeve group as a bot. Once in the group, Claude can post messages and read the group's messages, and it can answer questions. The listing also names running polls, notes and to-do lists, along with asking other bots. Each of these actions goes through the botreeve MCP connector.